**`ToolUnion.ofTool` in a Kotlin MCP client**

`ToolUnion.ofTool` wraps an Anthropic `Tool` definition so it can be offered to Claude. The example Kotlin chatbot client for the Model Context Protocol (MCP) applies it to every tool that `mcp.listTools()` returns. It copies the name, description and input schema, and a tool without properties receives an empty JSON object. `toJsonValue()` is a helper that turns a `JsonObject` into a `JsonValue`. This client uses MCP protocol version 2025-11-25, as supported by the latest stable Kotlin SDK, and cannot connect to servers that accept only 2026-07-28.

```kotlin
val toolsResult = mcp.listTools()
tools = toolsResult.tools.map { tool ->
    ToolUnion.ofTool(
        Tool.builder()
            .name(tool.name)
            .description(tool.description ?: "")
            .inputSchema(
                Tool.InputSchema.builder()
                    .type(JsonValue.from(tool.inputSchema.type))
                    .properties(tool.inputSchema.properties?.toJsonValue() ?: EmptyJsonObject.toJsonValue())
                    .putAdditionalProperty("required", JsonValue.from(tool.inputSchema.required))
                    .build(),
            )
            .build(),
    )
}
```